**Summary only, or summary plus recent messages?**

Once a long Messages API conversation has been summarized automatically, the developer chooses how much verbatim history follows the summary. An application can keep nothing extra and let the summary stand in for the older context. Alternatively, it can preserve the exact wording of the latest exchange by placing those turns after the summary. Both options belong to threshold compaction, a beta feature of the Claude API enabled by the `compact_20260112` edit, and the summary in question is the `compaction` block.